**Interview problem: design a headroom dashboard for several Claude organizations**

*Prompt.* A company runs three Claude Console organizations. Design a dashboard showing how close each comes to its Claude API rate limits.

*Model answer.*

Headroom is the gap between past usage and the configured limit, so two feeds are required. Past usage comes from the Usage and Cost Analytics API, and configured limits come from the Rate Limits API.

Each Rate Limits API entry describes a rate limit group:

```json
{
  "id": "rlt_01NwFawrTvAijwqn8AjKVBPS",
  "type": "rate_limit",
  "group": {
    "type": "model_group",
    "id": "rlg_01Hq7YkP3mZ9dTwRx4cVbN2s",
    "display_name": "Claude Opus 5.5"
  },
  "models": ["claude-opus-5-5", "claude-opus-5-6"],
  "limits": [
    { "type": "requests_per_minute", "value": 4000 },
    { "type": "input_tokens_per_minute", "value": 10000000 },
    { "type": "output_tokens_per_minute", "value": 800000 }
  ]
}
```

The parts that matter are `group`, which always has `type` and an opaque `rlg_` identifier, `models`, and `limits`, a list of `{type, value}` pairs.

Compare usage per group rather than per model, because model versions in a `model_group` share one set of limits. Here Claude Opus 5.5 and Claude Opus 5.6 draw on the same limits even though the label names only one. The `models` list gives every ID and alias counted against the group. Non-model groups have `models` set to `null` and no `display_name`.

Align rows across the three organizations on `group.id`, which is identical everywhere and never changes.

*Follow-up: why not the other fields?* The entry's own `id` differs per organization. `models` changes whenever Anthropic moves a model to another group. `display_name` is meant for display and might change.